Two weeks ago a product manager worked out a release checklist with Claude, and now he can't remember which conversation holds it. He scrolls through old titles, opening them one by one, planning to copy the checklist into today's conversation.

In Claude Desktop on third-party (3P), he can simply ask. In Claude Desktop 19.56994.0 or later, Claude in a Chat conversation can search and read the user's other chats and tasks on the device. A request such as "find the release checklist we wrote earlier and shorten it" is enough, whether the checklist came from a chat or from a task.

Claude does this without asking first, so no approval prompt appears before it reads an earlier conversation. The reach is limited to chats and tasks on that device. This access between chats and tasks can also be turned off.